**Q: Upgrading our MCP tunnel. Rotate the Beta token while I'm at it?**

Leave it alone if the tunnel runs release 3.0.0 or later. Rotating a Beta token disconnects the tunnel clients that use it, so don't rotate it for an upgrade.

The **Beta token** appears on the tunnel's page in claude.ai under **Organization settings > Tunnels** in Claude Enterprise. It can show for a tunnel on a `3.0.0-alpha` chart release, and also for one that has since been upgraded from alpha to release 3.0.0 or later. In that second case, follow the normal steps for upgrading to a new release and keep the existing token.